A form field that Claude locates in an uploaded image can be found again on a full-resolution scan, on the original image, or on a live screen by multiplying two fractions by that surface's width and height. Those fractions, between 0 and 1, are relative coordinates, computed from the pixel position the Claude API returned and the resized image's dimensions. When the target is a HiDPI screen whose logical coordinates do not equal screenshot pixels, a further division by the display scale factor is required.